**Hi! We pass our own `http_client` to `Anthropic(...)`, and it has callbacks that fire on every request and response for timing. What will those callbacks actually be handed after we move to the 1.x Python SDK?**

Those callbacks are event hooks, and under `anthropic` Python SDK 1.x their `request` and `response` arguments are `httpx2` types. `httpx2` is the maintained fork of `httpx` that the SDK now uses, and its attributes match, so whatever the hooks read keeps working. Edit only the annotations and `isinstance` checks that name `httpx.Request` or `httpx.Response`:

```python
import httpx2

def on_request(request: httpx2.Request) -> None: ...
def on_response(response: httpx2.Response) -> None: ...
```

Check the client carrying the hooks too. It must come from `httpx2` or be an SDK class such as `anthropic.DefaultHttpxClient`, because an old-`httpx` client passed as `http_client=` raises `TypeError` at construction.